Keeping Claude's command retries inside Claude Code's Bash sandbox is called strict sandbox mode, and it can be set from a settings file as well as from the **Overrides** tab of `/sandbox`. Excluded commands (`sandbox.excludedCommands`) and anything typed after `!` remain able to run unsandboxed. The key to write in `~/.claude/settings.json` is `sandbox.allowUnsandboxedCommands`, with the value `false`:

```json
{"sandbox": {"allowUnsandboxedCommands": false}}
```